Before an Owner removes trust in a certificate authority (CA) that a Claude Enterprise MCP tunnel install still uses, expect an immediate break in service. That install's requests fail from the first moment and stay broken until the CA is replaced or an Owner puts it back. Putting it back is off the table for any CA whose key might have leaked. This sudden failure is the effect of revoking a CA.